**`/logout`, `ant auth logout`, or moving a file: which one to use**

Your most recent sign-in method decides how to take a profile out of use in Claude Code. If you last signed in through Claude Code to a Claude Console account without an API key, `/logout` does it. A sign-in done with `ant auth login` is undone in the shell with `ant auth logout`. In every other case, relocate the profile's file out of the `configs/` folder of the Anthropic configuration directory. These three methods apply to the active profile, the one selected by `active_config` or named `default`.